**Why would an upload, of all things, return 404?**

A script in my `limited` cloud sandbox (Claude Managed Agents, beta) uploads a file to the Claude API and gets a 404. The message tells me nothing useful. Nothing should be "not found" on an upload, surely?

**Answer:** Look at the API key before looking at the file. File upload and download requests from a `limited` cloud sandbox can fail with a 404 whose message does not name the cause, which is why it is easily mistaken for a missing file. Check which organization owns the key that the script uses. If the owner is another organization, move the upload out of the sandbox. The same check and the same fix apply to downloads.